To make a Workspace using AWS credentials, sign a JSON POST and send it to the AWS host for your Region:

```bash
curl https://aws-external-anthropic.$AWS_REGION.api.aws/v1/organizations/workspaces \
    --aws-sigv4 "aws:amz:$AWS_REGION:aws-external-anthropic" \
    --user "$AWS_ACCESS_KEY_ID:$AWS_SECRET_ACCESS_KEY" \
    -H 'Content-Type: application/json' \
    -H 'anthropic-version: 2026-10-21' \
    -H "x-amz-security-token: $AWS_SESSION_TOKEN" \
    -H "anthropic-workspace-id: $ANTHROPIC_AWS_WORKSPACE_ID" \
    -d '{"name": "Workspace Name"}'
```

`$AWS_REGION` appears in both the URL and the signing string. The session token goes in `x-amz-security-token`, and `$ANTHROPIC_AWS_WORKSPACE_ID` goes in `anthropic-workspace-id`. This is the form that the Create Workspace endpoint takes on Claude Platform on AWS.